**Which value goes in the URL**

Tomás, a junior backend developer at a logistics firm, has a JSON record of an agent run open in his editor. It holds an agent ID, a title, a resource ID and more, and he is unsure which one tells Amazon Bedrock what to put away.

For Archive Session, the beta Managed Agents endpoint on Amazon Bedrock, only one path parameter exists: `session_id`, a string that uniquely identifies the session to archive. Session IDs look like `sesn_011CZkZAtmR3yMPDzynEDxu7`, so Tomás picks the value with that shape. An ID such as `agent_011CZkYpogX7uDKUyvBTophP` names an agent, which is a different object.

With the session ID substituted into `POST /anthropic/v1/sessions/{session_id}/archive`, his request line reads:

```
POST /anthropic/v1/sessions/sesn_011CZkZAtmR3yMPDzynEDxu7/archive
```